# The procedure-coding skill in Claude for Healthcare

Claude for Healthcare is a plugin published in Anthropic's GitHub repository anthropics/healthcare. It bundles skills for healthcare work, and those skills load only when they are relevant. One of them, procedure-coding, reads encounter documentation and assigns procedure codes from two code sets: CPT (Current Procedural Terminology) and HCPCS Level II (the second level of the Healthcare Common Procedure Coding System).

## Procedures and diagnoses

The plugin splits coding work between two sibling skills. Procedure codes belong to procedure-coding. The diagnosis side belongs to `icd10-cm`, which turns clinical notes into claim-ready ICD-10-CM diagnosis codes through the ICD-10 connector.

## What the skill codes

The README for procedure-coding lists these areas as covered:

- E/M (evaluation and management)
- procedures and surgery
- lab and pathology
- imaging
- medicine services
- HCPCS Level II supplies, devices, observation services and screening services
- CPT Category II tracking codes

The last item carries a condition. Category II tracking codes are gated to a quality-reporting context, so the skill's coverage of them depends on that context being present.

## Status

Everything in the Claude for Healthcare plugin is labeled experimental, and procedure-coding is no exception. The plugin is under active development and is provided as-is for evaluation against test or sandbox systems. Its README states that it is not validated for clinical use, is not a medical device, and "should not drive patient-care or coverage decisions without qualified human review."